An interior-design chat lets clients close the browser and return next week. Each message is saved as an ORM row, and on return the backend converts those rows back into API messages. With Claude Mythos 5.1, a model with preserved thinking, that conversion needs inspecting. The Claude API recomputes a record of `system`, `tools` and all earlier messages from what is sent, and it requires a match with each `thinking` block's `signature`.

The question to answer is whether the replay uses the stored wire JSON, meaning the messages as they were actually sent, or rebuilds them from database objects. A rebuild is where edits to already-sent messages hide. Some differences are ignored, such as key order or string content versus a single text block, but interior whitespace, `tool_use.input` values, tool-result text and image bytes count. A mismatch loses the reasoning after the edit (`drop_block`) or fails the request (`error`).